**Changing which Plugins a Claude Tag Bundle holds**

Adding one Plugin to a Claude Tag Bundle means sending the complete list, because the value of `plugin_ids` overwrites whatever was there. Newly added Plugins must be available to the organization, but the ones already in the Bundle may always stay. A request without `plugin_ids` has no effect, whereas null or an empty list removes every Plugin:

```
POST /v1/organizations/claude_tag/bundles/{bundle_id}/plugins

{"plugin_ids": []}
```

The beta API calls this Update Bundle Plugins. The current identifiers come from a `GET` on that path, named Get Bundle Plugins.